**Zoho Billing in the Claude marketplace**

Zoho Billing is a connector listed in the Claude marketplace, at claude.com/marketplace/plugins/zohobilling. Its listing uses two names for it, the Zoho Billing MCP Server and the Zoho Billing MCP connector, where MCP stands for Model Context Protocol. According to the listing, the server lets AI assistants access and manage billing and subscription data using natural language, meaning that a person states a request in ordinary words. The page carries an "Add to Claude" link.

The listing describes the connector's scope by naming the kinds of record it can manage. Five are named outright: customers, subscriptions, invoices, payments and plans. The list then closes with a broader category, "related billing records", whose members are not spelled out.

A separate statement in the listing covers the actions that change data, and it comes with a condition. With the required permissions, the connector can create, update and manage billing operations and records. The ability to add a record or alter an existing one therefore depends on those permissions being in place. The listing does not name the individual permissions.

Taken together, the description answers three questions about the Zoho Billing connector. The means of interaction is natural language. The subject matter is billing and subscription data, from customers and plans to invoices and payments. The condition on creating, updating and managing operations and records is that the connector holds the required permissions.